**Continuing a long tool-using turn that the server paused**

A long agentic exchange with Claude, such as repeated zooms into a chart, can end early because the API paused the turn rather than finished it. Recovery is the developer's job: collect the messages so far, add the paused assistant content at the end, and hand that list to a fresh runner. This manual step was needed because, at the time of the Claude Cookbook zoom-tool recipe of November 22, 2025, `client.beta.messages.tool_runner` in the Anthropic Python SDK had no automatic resumption. The condition to detect is the stop reason `"pause_turn"`:

```python
final = runner.until_done()
paused = final.stop_reason == "pause_turn"
```